A medical writer faces a report that will run to several hundred pages, full of tables and figures, with every claim needing a reference. She doubts that any AI tool can produce more than a few paragraphs of loose prose. Anthropic's case study on Bluenote describes something larger. Bluenote builds AI agents for life sciences organizations using Claude, and according to the case study those agents generate complex scientific documents that are multiple hundreds of pages long. The output includes in-text tables, figures and citations along with the prose, which are the elements she was worried about. The reported generation time is minutes. Bluenote's agents also highlight calls to action where human experts should contribute context and review, so a writer still has a part in the finished document.